**Worked example: a new hire, a donor's gift card and Claude Cowork**

This example comes from "Hire and onboard a new team member with Claude," a Claude Academy tutorial in the Claude for Nonprofits in Action series. The tutorial uses Claude Cowork and runs from an open role through a new team member's first 90 days. The example picks up after a development associate has been hired.

*Before her first day.* With the hire settled, Claude planned the associate's first 90 days in Claude Cowork. The plan started with the paperwork and setup that had to be finished ahead of day one.

*A question from the new associate.* A donor has given the development associate a gift card, and she wants to know if she may keep it. She asks:

"A donor gave me a gift card. Can I keep it?"

*Where the answer comes from.* Claude answers from the handbook. The question is a matter of workplace policy, and the handbook is the basis for Claude's reply.

*Where this sits in the whole tutorial.* Answering from the handbook is the last of three stages that Claude Cowork covers. The first was building the hiring packet before the hire. The second was planning the first 90 days after the hire. The third is this one, where the new team member asks a question and Claude replies from the handbook.